**Decision Guide: Picking a Command in the Commercial Counsel Plugin**

Each situation below maps to a command or skill in the Commercial Counsel plugin (`commercial-legal`) from Anthropic's claude-for-legal repository. The playbook is the team's own set of contract positions.

**A contract needs checking against the playbook.** Run `/commercial-legal:review [file]`, which accepts a vendor agreement, an NDA or a SaaS subscription. The plugin has three review skills. The vendor-agreement-review skill performs a full playbook-vs-contract deviation analysis with redlines. The nda-review skill gives a fast GREEN/YELLOW/RED triage so that legal only reads the NDAs that need it. The saas-msa-review skill is a subscription-specific overlay covering auto-renewal, price escalation, data exit and SLAs.

**The business needs to understand a review.** The stakeholder-summary skill produces a two-paragraph business translation of a legal review.

**An issue needs an approver.** Use `/commercial-legal:escalation-flagger`. It matches the issue to the escalation matrix, routes it to the right approver and drafts the ask.

**A cancellation deadline may be close.** Use `/commercial-legal:renewal-tracker` to see what renews in the next 90 days and when the cancel-by deadlines fall.

**A contract has been amended.** Use `/commercial-legal:amendment-history [file(s)]`. It can summarize how the contract has changed across the base agreement and all amendments, or it can trace one specific provision to its current controlling language.

**The practice serves several clients.** Use `/commercial-legal:matter-workspace`, with the options new, list, switch, close and none. This command is for multi-client private practice only. It isolates each client or matter so that context does not leak across them.